A cost accountant likes to check the morning report by dividing a part's scrap dollars by its scrap count to see whether the unit cost comes out right. That check only works if the count shown is the one actually used in the multiplication.

The daily-production-report skill in the Claude for Manufacturing plugin requires exactly that. Every quantity in the priced-losses table must be the row from the figures block, the report's set of computed figures, printed as it is. The scrap count beside a part's dollar figure is therefore the same number the dollar figure was multiplied from. In the skill's words, a table that says 155 units against a figure computed from 62 "has been typed, not printed." Claude is told to build the table from the block, following the plugin's `shared/computed-figures.md`, and never from memory of it.